How does a worker calling the Claude Messages API know when to stop retrying a 429? Most 429s are retryable, but one raised because the usage tier's monthly spend cap was reached keeps failing until access resumes. The Messages API marks that case inside the error body. A worker can look up the path `error.details.error_code` and leave its retry loop when the value is `enforced_spend_limit_reached`. Such a response also lacks a `retry-after` header.